After each game, a chess coaching site runs a non-streaming request to Claude Opus 5.6 and prints "How the coach thought about it" from the reasoning summary. For the most tangled positions that box is empty. The developer assumed that turning streaming off would guarantee at least a partial summary.

It doesn't. On Claude Opus 5.6 and Claude Sonnet 5.6, the summary in a `thinking` block (requested with `display: "summarized"`) arrives only after the reasoning ends. When something cuts the reasoning off first, the block comes back without a summary. A refusal, an error, or a limit such as `max_tokens` can each do this, in streaming and non-streaming Claude API requests alike.

The site should hide the box when `thinking` is empty and handle the cause through the response's stop reason or the error. An empty `thinking` field can also appear in a response that finishes normally.